**My Zoom webhook endpoint has about three seconds to send back a 200, right?**

That's right. The Express.js webhook server example in the Zoom plugin, found in Anthropic's knowledge-work-plugins repository, says a Zoom webhook endpoint should always respond with HTTP 200 within 3 seconds. In the basic server, the instruction appears as a comment at the end of the `/webhook` handler, after the event has passed signature verification and been handed to the event router:

```javascript
handleEvent(event, payload);

// Always respond with 200 within 3 seconds
res.status(200).send();
```

The example gives the same 3-second limit for answering the validation request that Zoom sends when a webhook URL is added or changed.